The `cdk_testing` element of `BUILD_PLAN_TEMPLATE.md`, from the archived anthropics/riv2025-long-horizon-coding-agent-demo repository, describes what tests of the CDK infrastructure should verify. It names three kinds of check: resource counts (for example, "stack creates 1 HTTP API, 5 Lambda functions"), resource properties (for example, "Lambda runtime is nodejs20.x"), and IAM policy assertions. The tests go in `infrastructure/test/` and use `aws-cdk-lib/assertions`.